**A PHP dev's question: can my handler execute every custom tool call the moment it shows up?**

*Our Claude Managed Agents client runs the tool whenever an `agent.custom_tool_use` event appears. A teammate says that's wrong.*

Your teammate is right. In Claude Managed Agents (beta), each `agent.custom_tool_use` event carries a permission outcome, and your handler has to read it first. The field is `evaluated_permission`, spelled `evaluatedPermission` in PHP and Java and `EvaluatedPermission` in C# and Go.

- With `allow`, execute the tool and send `user.custom_tool_result` immediately.
- With `ask`, send a `user.tool_confirmation` event before anything else, and execute the tool only if the call was approved.
- On a denial, execute nothing and send no result. The server answers a denied call itself.